Whether a covenant is enforceable, what pay-transparency or salary-history limits apply, and which exemption criteria govern a role are questions to be researched and cited afresh for each hire, at the time of review. That is the design of `hiring-review`, a skill in the employment-legal plugin of Anthropic's claude-for-legal repository, which holds no statement of these rules itself. In the skill's own view most of an offer letter is boilerplate, and checking the jurisdiction and the restrictive covenants is where it "earns its keep."